**A colleague told me the only "render" option in the CNA TAIWAN NEWS connector is a timeline. True?**

Your colleague has that wrong. The 中央社新聞 CNA TAIWAN NEWS connector, which lets Claude query the database of Taiwan's CNA (中央社), lists four render tools, and the timeline one is just one of them. The full set is `render-brief`, `render-knowledge-graph`, `render-newspaper` and `render-timeline`. The Claude marketplace listing shows these names without describing their output in detail. They make up four of the connector's 18 tools, and using them requires an active account.